After a hardware swap, a backend developer named Mei can't find the coding sessions she ran in Claude last week. Her administrator confirms that she owns the folders he copied from her old machine and wonders what else could differ between the two.

Mei uses Claude Desktop on third-party (3P), whose data lives on the device. In a move by copy, an administrator copies the user's application-data directory and related folders to the same paths on the new device. That directory holds a file named `ant-did`, and it must have the same contents on the new device as on the old one.

The administrator compares `ant-did` on both machines. If the contents differ, he starts the copy again from step 1 of the copy procedure. The old machine still has Mei's data, so it stays in the office until her chats, tasks, Code sessions, and projects appear on the new one.